When someone was granted a role on a Claude project and their account was later deleted, the Claude Compliance API has no identifier to show for them. In the response of `GET /v1/compliance/apps/projects/{project_id}/collaborators` (List project collaborators), the identifier of such an individual collaborator is null, while for other users it is a tagged ID string. These entries carry `type: "user"`, and the nullable identifier field is `user_id`.